**Writing alert rules for a self-hosted Managed Agents fleet**

An alerting system needs signals, and for self-hosted workers in Claude Managed Agents (beta, header `managed-agents-2026-04-01`) they all come from one request: `GET /v1/environments/{environment_id}/work/stats`. A worker is the process you run that claims work items from an environment's queue. A completely quiet environment, with nothing queued and no recent polling, answers like this:

```json
{"type": "work_queue_stats", "depth": 0, "pending": 0, "oldest_queued_at": null, "workers_polling": 0}
```

Four rules can be built on those fields.

**Rule 1: backlog.** Base it on `depth`, the count of items that no worker has claimed yet. The same number is the input for deciding how many workers to run.

**Rule 2: stalled worker.** Base it on `pending`, the count of items that have been claimed but not acknowledged. Because the worker helpers send the acknowledgment before they start processing an item, a healthy fleet keeps this figure close to zero. Fire on a non-zero value that persists, which points to a worker stuck between the claim and the acknowledgment.

**Rule 3: liveness.** Base it on `workers_polling`. A worker counts toward it if it has polled at some point in the past 30 seconds.

**Rule 4: waiting time.** Base it on `oldest_queued_at`, the timestamp of the oldest item that is still in the queue. That item can be unclaimed, or it can be claimed and unacknowledged, so the timestamp spans the populations behind both `depth` and `pending`. The rule has to tolerate an absent value, since the field is `null` whenever no item qualifies. SDKs express the absence differently: Python and Rust give `None`, Ruby gives `nil`, Java gives `Optional.empty()`, and Go gives `""`.